Practical lessons on AI assistants, agents, Codex, coding agents, MCP and SaaS, together with a personal learning path, are available through a plugin in the Claude marketplace. The plugin brings MakeBox's AI school to learners in the form that its listing calls an MCP App. It is named AI School by MakeBox, and its page is at claude.com/marketplace/plugins/ai-school-by-makebox.